Race organizers ask a marathon-results assistant things like the median finish time per age group, and the developer answers by stuffing the entire timing file into the prompt. Requests are expensive and the numbers are often off. On the Claude API, the better route is to pass data files through code execution, so Claude works on the file by running code rather than reading every row as input tokens. In Anthropic's test on a data task of 25 questions, this approach cost 92% less, ran faster, and got all 25 answers right where the alternative got 7. That saving was measured with prompt caching off, so an app that already caches its file should measure its own difference, recording cost per task next to the count of correct answers.